**An empty `/hooks` menu in Claude Code after editing settings**

A stray comma after the last item, or a comment left in the file, makes a Claude Code settings file invalid JSON, and that can leave the `/hooks` menu without the hooks you wrote. Remove both and check again. A misplaced file is another cause of the same symptom. Hooks for a project belong in `.claude/settings.json`, while hooks meant to be global go in `~/.claude/settings.json`.